**Once my script swaps a plugin on a Claude Tag Bundle, is the API response the only trace? I'd like to know what to look for afterward.**

The response isn't the only trace. Changing a Bundle's plugins also records an event, and that event is one of the Claude Tag Activity Feed events, so look it up there.

For context, a Bundle gives Claude tools in the Slack channels and workspaces it's attached to, and its plugins add skills, hooks, and MCP servers to Claude's sessions. The response to an update holds the Bundle's new list in `plugin_ids`. These calls belong to the Claude Tag API, a beta (header `experimental-claude-tag-2026-10-21`) that only Claude Enterprise organizations can use.